**Computer use, screenshots, Developer mode and the built-in browser under the HIPAA configuration**

Computer use, where Claude controls the screen, is not available in a Claude Enterprise organization with the HIPAA configuration applied. That organization setting brings local Claude Code and Cowork sessions under Anthropic's Business Associate Agreement (BAA). Screenshot capture into Cowork, Developer mode in Claude Desktop, and the built-in browser in Cowork and the Code tab of Claude Desktop are unavailable as well. One exception remains: the Code tab's Preview pane still opens local development servers.